An aquarium-care chat handles each incoming message in a short-lived function. After a backup Claude model answers a declined question about treating sick fish, the hobbyist's next message is sent to the original model again, and so is the one after it.

This chat uses client-side fallback, the beta SDK middleware that retries refused requests on a developer's list of models. The middleware relies on a state object, which is the record of which model answered in a conversation. Without that object, nothing remembers that the backup model took over, and every turn starts at the first model.

The fix is to keep one state object for the hobbyist's conversation and pass that same object with each request in it. When every turn returns to the first model, check whether each call actually receives it.